**Briefing: the CiteLLM plugin**

CiteLLM is a plugin listed in the Claude marketplace at claude.com/marketplace/plugins/citellm. Superdocs made it, and the listing carries the label "Anthropic verified."

The marketplace entry describes the plugin in one line: "Answers from your PDFs, cited to the exact passage and highlighted in an interactive viewer." That line makes three separate statements about what CiteLLM does.

The first concerns the material that the plugin works from. CiteLLM draws its answers from the user's own PDF files.

The second concerns citation, which means pointing from an answer back to the text that supports it. According to the listing, CiteLLM ties its answers to the exact passage in the PDF.

The third concerns display. The listing says the answers are highlighted in an interactive viewer, so highlighting accompanies the passage-level citation.

Two organizations appear on the entry, and their roles differ. Superdocs is credited as the maker of CiteLLM. Anthropic's name appears in the verification label attached to the plugin in the marketplace.